**Q: Our websocket relay restarted. To work out what the client still has to answer in the session, is the `requires_action` idle event enough?**

No. In a Claude Managed Agents (beta) session with async tools, the agent's scripts keep running while tool calls are open, so a call can wait on your client while its thread is `running`. The latest idle event might therefore leave that call out. Use the normal procedure for reconnecting without missing events, but don't skip the calls in the history. List the session's threads, then list each thread's events from the very start. From that history you collect the calls that might still need an answer and filter out the ones that are already settled.